Reviewing a pull request for an in-house Windows meeting client, a tech lead wants a checklist of the calls that should appear when Zoom draws the video and the app only arranges it.

That arrangement is the SDK-rendered custom UI of the Zoom Meeting SDK for Windows. The Meeting SDK (Windows) skill in the partner-built Zoom plugin, found in the anthropics/knowledge-work-plugins repository, lists its key APIs:

```
CreateCustomizedUIMgr() / DestroyCustomizedUIMgr()
ICustomizedUIMgr::CreateVideoContainer() / DestroyVideoContainer()
ICustomizedVideoContainer::CreateVideoElement()
IActiveVideoRenderElement::Start() / Stop()
INormalVideoRenderElement::Subscribe(userId)
IVideoRenderElement::SetPos(RECT) / Show() / Hide()
```

The UI manager and the video container each have a matching create and destroy call. The container creates video elements, which are regions within it. An active element is started and stopped, a normal element subscribes to a `userId`, and `SetPos(RECT)`, `Show()` and `Hide()` handle placement and visibility. Custom UI mode (`ENABLE_CUSTOMIZED_UI_FLAG`) is required.